**Keeping the CA key outside an MCP tunnel deployment**

Two of the three certificate options for a Claude Enterprise MCP tunnel place the certificate authority's key in the deployment. A team that needs the key kept elsewhere has one remaining choice, and so does anyone installing with Kustomize or `kubectl apply`. The cost is running a dedicated CA and handling issuance and renewal of the proxy's certificate. That choice is called **Your own server certificate**.